Version one of a freight-free furniture marketplace's listing writer sends all Claude traffic under the company's own identity, while sellers pay for their usage. Next year's roadmap mentions giving each seller an isolated credential. The current callback saves only the connection ID and throws the rest away.

That shortcut blocks the roadmap. In Linked billing, a Claude Platform OAuth beta on the Claude API, requests sent as your operator service account don't need the customer's OAuth tokens, so discarding them breaks nothing today. The code exchange at `auth.claude.com`, however, returns those tokens only once, and using a separate credential for each customer requires them.

Change the callback to store `access_token`, and `refresh_token` if you asked for `offline_access`, as secrets alongside `connection_id`. Recovering a discarded refresh token means unlinking the seller and having them link again.